Dmitri is writing a helper script that gives Claude Code its file path suggestions. He had planned to hard-code his project's location in it, and to rebuild his whole file index on every run, which takes about twenty seconds.

Two details of the `fileSuggestion` setting, which runs a custom command for `@` file path autocomplete, change that plan. First, Claude Code runs the command with the same environment variables as hooks, including `CLAUDE_PROJECT_DIR`, so the script can read that variable instead of a fixed path. Second, Claude Code stops waiting after five seconds, so a twenty-second rebuild is too slow. A lookup in a pre-built file index suits the limit better.

He registers the script like this:

```json
{
  "fileSuggestion": {
    "type": "command",
    "command": "~/.claude/file-suggestion.sh"
  }
}
```